A developer who wants to search trusted Microsoft documentation from Claude while working on a development task can find a plugin for that purpose in the Claude marketplace. It is named Microsoft Learn, and its page is at claude.com/marketplace/plugins/microsoft-learn. That page offers an "Add to Claude" link for adding the plugin.